The `tres-request-skill-update` skill, which submits feedback about the TRES Finance plugin for Claude Code, gives Claude rules for writing the feedback description. Claude is to synthesize the user's answers into a clear, readable narrative instead of dumping Q&A pairs, and to lead with the most important point. It should also include concrete details such as tx hashes, error messages and specific steps, because the skill says these are what make feedback actionable.